**Q: My impression is that etoro's CEO sees Claude as more than a way to code faster. Fair reading?**

That reading is right. In Anthropic's customer case study on etoro's 2026 work with Claude, founder and CEO Yoni Assia treats the company's rebuild as a beginning. His words were: "Claude is changing more than how quickly we write code. It is changing how quickly we can learn, build and turn an idea into something real for our users." The case study describes how etoro rebuilt its mobile app in months instead of years and launched etoro Edge, a desktop platform for active traders, then carried the same way of working into its internal agents and its brand.